**Q: Someone on my team says the `/claude-api` skill in Claude Code covers Managed Agents too, not just the Claude API. Is she right?**

She is. Claude Code's changelog records that the `/claude-api` skill was updated to cover Managed Agents alongside the Claude API. The update is listed under two consecutive versions, 2.1.97 and 2.1.98. The 2.1.97 entry reads: "Updated `/claude-api` skill to cover Managed Agents alongside the Claude API". The word "alongside" matters here, because Managed Agents coverage was added to the skill while its coverage of the Claude API stayed in place.